A DevOps engineer has exchanged only a dozen short messages with Claude Code, yet the session seems to be running out of room. He can't see how so little typing could fill anything.

His messages are just one part of what Claude Code's context window holds. The window also contains the rest of the conversation history, file contents, command outputs, CLAUDE.md (his persistent project instructions), auto memory (learnings Claude saves), loaded skills, and system instructions. Each log file Claude reads and each command it runs adds to the total, so context fills up as work goes on. To see what is using the space, he runs:

```
/context
```

Claude Code compacts automatically as the window fills, but instructions from early in the conversation can get lost, so rules that must persist belong in CLAUDE.md.